A subtitle-translation studio resends a long glossary with each batch of lines. The lead developer wants to stop paying full price for that repetition, but worries that anything "stored" means old translations being replayed for new scenes.

Claude prompt caching stores prompt prefixes so the API can resume from them. It has no effect on output token generation, and the response is identical to the one the studio would get without caching. In the Python SDK, one top-level field turns on automatic caching:

```python
client = anthropic.Anthropic()

response = client.messages.create(
    model="claude-opus-5-6",
    max_tokens=1024,
    cache_control={"type": "ephemeral"},
    system="You translate film subtitles from English into Spanish.",
    messages=[{"role": "user", "content": "Translate: 'We leave at dawn.'"}],
)
print(response.usage.model_dump_json())
```

What caching reduces is processing time and cost for repeated input. A real prompt must reach the minimum token count for its model and platform, which this short example is not meant to show.